Elena's team has a slider in their analytics tool that lets users choose how hard the model works on a question. She wants to grey out any position the selected model cannot handle.

The beta Models API of the Claude platform describes this through `BetaEffortCapability`, which covers effort (reasoning_effort) support. It contains an overall `supported` boolean and one entry for each effort level: `low`, `medium`, `high`, `xhigh` and `max`. Every entry is a `BetaCapabilitySupport` object with its own `supported` boolean, and `xhigh` is the only one of the five that can also be null.

Elena maps each slider position to the matching entry and enables it when that entry's `supported` is true. For `xhigh`, her code first checks whether the entry is null, a check the other four levels do not need.